A pull request for a used-bookstore's blurb writer adds thirty lines that read a token file and post it to Microsoft's login endpoint. The reviewer notices that the service, running on Azure Kubernetes Service (AKS) with Entra Workload Identity, already imports the Azure Identity client library.

In that case the hand-written request is unnecessary. To reach the Claude API through Workload Identity Federation, get the Microsoft Entra token from `DefaultAzureCredential` with the scope `api://<APP_ID>/.default`, where `<APP_ID>` is the client ID of the app registration representing the Claude API audience. The library handles the Entra exchange itself, reading three environment variables that the AKS webhook injects: `AZURE_FEDERATED_TOKEN_FILE`, `AZURE_CLIENT_ID` and `AZURE_TENANT_ID`.

The resulting token is supplied to the Anthropic SDK's identity token option, `identity_token_provider` in Python. The SDK then exchanges it at `POST /v1/oauth/token` and refreshes the Anthropic access token.